**Which Claude Console page handles which workspace task**

Workspace administration on Claude Platform is spread over several Console pages. A workspace separates a project, environment or team inside an organization, and this reference maps each task to its starting point.

**Workspaces page (`platform.claude.com/settings/workspaces`)**
- *Create.* Click **Create workspace**, which opens `platform.claude.com/settings/workspaces/new`. Type a name, select a color for visual identification and click **Create workspace** again to finish. Only organization admins can do this.
- *Rename or recolor.* Select the workspace from the list, open the **More actions** menu (three dots), choose **Edit details**, make the change and save. The default workspace, which every organization has, can't be renamed, archived or deleted.

**Members page (`platform.claude.com/settings/members`)**
- *Add a person.* Click **Add to workspace**, then select three things: the workspace, the organization member and the workspace role. Click **Add to workspace** to confirm. Claude Platform on AWS and Claude Models on Google Cloud (Anthropic managed) don't use member assignment, because the cloud provider's identity and access management (IAM) controls access there.

**Any page that belongs to a workspace**
- *Switch workspaces.* Open such a page, for example Files (`platform.claude.com/files`), and use the workspace picker in the sidebar.

**Limit pages**
- *Control spending and request rates.* A workspace's spend limits and its rate limits are set on different Console pages, so configuring both takes two visits.